The head of a small research boutique worries that numbers get mangled when moved by hand from spreadsheet to document. She asks how Claude pulls four earlier work products into one report.

Task 5 of the initiating-coverage skill (anthropics/financial-services) tells Claude not to copy and paste manually. Each file type has its own tool:

- Read tool for `[Company]_Research_Document_[Date].md` (Task 1) and `[Company]_Valuation_Analysis_[Date].md` (Task 3)
- XLSX skill for `[Company]_Financial_Model_[Date].xlsx`, the Task 2 model with Task 3's tabs
- DOCX skill to insert `task4_charts/chart_XX.png` images (Task 4), add paragraphs and tables, and save `[Company]_Initiation_Report_[Date].docx`

According to the skill, this approach is efficient and reproducible, and it ensures that data flows correctly from source files to the final report.